The Python SDK's `client.beta.agents.create` method takes `name`, `model`, `system` and `skills` as keyword arguments to define a Claude Managed Agents (beta) agent. Below, an agent on `claude-opus-5-6` receives Anthropic's pre-built Excel skill, `xlsx`, and a custom skill referenced by its Skills API ID. The TypeScript SDK accepts identical fields, gathered into one object passed to `await client.beta.agents.create({...})`.

```python
agent = client.beta.agents.create(
    name="Financial Agent",
    model="claude-opus-5-6",
    system="You are a financial analysis agent.",
    skills=[
        {"type": "anthropic", "skill_id": "xlsx"},
        {"type": "custom", "skill_id": "skill_abc123", "version": "latest"},
    ]
)
```